A `-32601` (Method not found) error is what an MCP server without Events support returns for any request in the `events/*` family. A conforming client should not reach that point: SEP-3415, the Final proposal of 2026-10-05 that defines Events for Model Context Protocol revision `2026-07-28` onward, forbids it (MUST NOT) from sending those requests to a server that has not advertised the extension. The client initiates every `events/*` request, so checking the server's capabilities first falls to the client.